XMemo is a plugin listed in the Claude marketplace. Its listing describes it as "the Memory OS for AI agents." According to that listing, XMemo gives Claude a memory that the user owns and that is shared with the user's other AI tools. The stated result is that a person can switch from one AI to another and keep projects, decisions, preferences, and progress.